**Minimum iOS version for the Home Screen widgets Claude makes? And does extra large work on iPad?**

Custom Claude widgets, the ones you ask Claude to make in a chat, need iOS 26.4 or later on an iPhone, or iPadOS 26.4 or later on an iPad, along with the latest version of the Claude app. On anything older, Widgets doesn't appear in the Add Widget list. The extra large size has a stricter requirement: it needs an iPhone with iOS 27, so an iPad doesn't qualify. The feature is in beta, and it's available on the Pro, Max, and Ultra plans.